**The `page` parameter of List Compliance Roles**

`page` is an optional string query parameter of the List Compliance Roles endpoint (`GET /v1/compliance/organizations/{org_uuid}/roles`) in the Claude Compliance API. It accepts the pagination token found in the `next_page` field of a previous response, and passing it retrieves the next page of results. The token is opaque: clients should not try to parse it or interpret its contents, since the format may change without notice.